For a community radio station, a volunteer is coding a Go program that has Claude draft the morning weather chat and feeds it to a teleprompter bit by bit. She has an object representing the incoming reply and wants to know which calls operate it, and in what order.

The stream returned by `client.Messages.NewStreaming` in the Claude API Go SDK is worked with four methods. `Close()` is deferred immediately after creation. `Next()` serves as the loop condition. `Current()` hands over the event for that pass. `Err()` reveals any failure once the loop is over.

```go
stream := client.Messages.NewStreaming(ctx, params) // params: anthropic.MessageNewParams
defer stream.Close()

message := anthropic.Message{}
for stream.Next() {
    event := stream.Current()
    if err := message.Accumulate(event); err != nil { log.Fatal(err) }
}
if err := stream.Err(); err != nil {
    log.Fatal(err)
}
```

Here each event is added to a message; the teleprompter code would go in the same loop body.